Over 200 million titles and industry pairings, spread across multiple languages, are processed and analyzed with Claude in Amazon Bedrock at one workforce analytics company, according to an Anthropic customer case study. That volume of data supports client insights on competitor benchmarks, workforce dynamics, the evolution of skills and trends in hiring. The company doing this work is Aura Intelligence, whose platform is built for Organizational Decision Intelligence.